**Should an audit of a whole monorepo and a review of one module get the same number of subagents? Going by Anthropic's orchestration mode example.**

No, the count should follow the size of the request. The Granularity guidance in the description of `Workflow`, the example's tool for running subtasks as parallel agents, gives two reference points. A focused review of a module of a few hundred lines rarely needs more than about ten subtasks, while a broad audit of a large codebase can justify more. In both cases the unit of division is the same: each subtask takes one distinct concern, component or question. The description steers away from carving work up per line or per file section.